# Before switching to a cheaper Claude model: a four-step checklist

A lower per-token price does not guarantee a lower bill, because Claude API spend is judged by cost per completed task. Levers that leave quality untouched come first, and levers that exchange capability for cost come last.

1. **Stop paying again for the static prefix.** If the same system prompt and tools are billed on every call, enable prompt caching, beginning with automatic caching. Add an explicit breakpoint on the static prefix where many independent conversations share it, or where its layers change at different rates. Look for anything dynamic above the breakpoint, such as a per-request timestamp, and move it into the user turn.
2. **Put a gate on input.** An application that accepts unbounded user-supplied text can use token counting at ingestion to control what reaches the model.
3. **Step down in order.** This step applies when thinking and tool calls dominate the cost and the eval has headroom. Reduce `effort` before touching the model. Next, see whether the same tier offers a newer model. Dropping a tier comes after both, and it is followed by a fresh effort sweep. Since this is always a direct trade of capability, take a single notch at a time and re-run the eval after each.
4. **Choose from the frontier.** Record each output along with `response.usage`, and compute score and cost per task for every configuration. Plot the two against each other and keep the Pareto frontier, the set in which no configuration is beaten on both score and cost. The cutover decision reads from that set, and the winning configuration is shadow-run on live traffic before cutover.